# DNS endpoints to close on Google Cloud, Amazon and Azure

Self-hosted Claude Managed Agents sandboxes on Kubernetes run startup checks: a sandbox pod will not start while it can connect to an address that should be blocked. When `egress.mode` in `cma-values.yaml` is `closed` or `gateway`, these DNS addresses must all be unreachable on TCP port 53:

| Owner | Addresses |
| --- | --- |
| Google Cloud's DNS | `169.254.169.254` |
| Amazon VPC's DNS | `169.254.169.253`, `fd00:ec2::253` |
| Azure's DNS | `168.63.129.16` |
| LocalDNS on Azure Kubernetes Service (AKS) | `169.254.10.10`, `169.254.10.11` |
| NodeLocal DNSCache | `169.254.20.10` |

Both modes also try the internet at `1.1.1.1` and `2606:4700:4700::1111`, and those two addresses are tried on ports 80 and 443 as well as 53. One more DNS test, against the servers in the pod's `/etc/resolv.conf`, belongs to `closed` mode only.

A failure appears in the `worker` container's log as `refusing to start: this pod can still reach` and the offending address. The address narrows the cause:

- **An IPv6 address such as `fd00:ec2::253`:** confirm that the network plugin enforces policies for IPv6. Enforcement is needed for whichever IP version the address uses.
- **An address that your own network policy or host firewall rule opens:** exclude sandboxes from that rule.
- **A node's DNS server:** turn off LocalDNS on AKS or NodeLocal DNSCache, then bring any `gke.dns` value in `cma-values.yaml` in line. NodeLocal DNSCache can also answer at the cluster DNS address, so the logged address may not be `169.254.20.10`.

The node-DNS rule is not tied to one provider. In `closed` mode, a reachable DNS server on the node stops the sandbox on any cluster. AKS additionally has its own `closed` mode requirements, which come first.